Managed Agents scheduled deployments, which start agent sessions on a cron schedule, are available in beta on three platforms: the Claude API, Claude Platform on AWS and Claude Models on Google Cloud (Anthropic managed). The feature is not eligible for zero data retention (ZDR), with self-hosted Managed Agents under Legacy ZDR as the exception. Sessions are stateful resources, and their transcripts persist until you delete them.